An insurance-quote agent has stopped to wait for a rate lookup that the broker's application performs. During the wait, a new discount rule arrives, and the developer wants to deliver both the lookup answer and the rule without an error. The question is how to arrange them.

In Claude Managed Agents (beta), the wait shows as an idle session with stop reason `requires_action`. In that state, a `system.message` event (system-level context, available on models that support it) must trail a tool result event in the same request. Put both in one `events` list for `client.beta.sessions.events.send` in the Python SDK:

1. The tool result event with the rate lookup's answer.
2. The `system.message` event with the discount rule.

One exception applies. A session with async tools, where the agent calls its tools from scripts that it writes, can accept a `user.message` followed by a `system.message` in this state.